# Code Review: The Top of `index.ts` in a TypeScript MCP Chatbot

This review covers the Anthropic-side imports and the constants of a TypeScript chatbot client for Model Context Protocol (MCP) servers, written after the MCP client tutorial.

```typescript
import Anthropic from "@anthropic-ai/sdk";
import readline from "readline/promises";
import dotenv from "dotenv";

dotenv.config({ quiet: true });

const ANTHROPIC_MODEL = "claude-haiku-5-5";
const MAX_TOKENS = 10000;
const MAX_TOOL_TURNS = 10;
const SYSTEM_PROMPT =
  "You are a helpful assistant. Use the available tools when they help answer the question.";

type ImageMediaType = Anthropic.Base64ImageSource["media_type"];
const SUPPORTED_IMAGE_TYPES = new Set<string>([
  "image/jpeg",
  "image/png",
  "image/gif",
  "image/webp",
] satisfies ImageMediaType[]);
```

**Imports: approved.** `Anthropic` is the default import of `@anthropic-ai/sdk`, and `readline` comes from `readline/promises`. The call `dotenv.config({ quiet: true })` loads environment variables from `.env`.

**`MAX_TOKENS`: add a comment.** A later maintainer may shrink 10000 to the length of a typical answer. `claude-haiku-5-5` thinks adaptively unless told otherwise, and the Messages API parameter `max_tokens` caps thinking plus the reply. The number has to leave room for both, and the code should say so.

**`MAX_TOOL_TURNS`: approved.** A tool turn is one round of tool calls, and this constant caps a single query at 10 rounds.

**`SYSTEM_PROMPT`: approved.** The wording matches the tutorial and tells Claude to use the available tools when they help answer the question.

**`SUPPORTED_IMAGE_TYPES`: approved.** The set lists the four image media types that the Messages API accepts: JPEG, PNG, GIF and WebP. The `satisfies ImageMediaType[]` clause makes the compiler check each string against `Anthropic.Base64ImageSource["media_type"]`.